**Using `ProxyJump` or a certificate with a Claude Desktop SSH session**

*Server needs ProxyJump plus an SSH cert. Where do those go in the Add SSH connection dialog?*

They go in `~/.ssh/config`, under a `Host` entry. Then type that entry's name, such as `devbox`, into the **SSH host** field in Claude Desktop. The SSH session, which runs Claude Code on the remote machine, connects with the entry's settings, for example `IdentityFile`, `CertificateFile`, `ProxyCommand` and `ProxyJump`. Kerberos sign-in works as well, provided your SSH config turns it on for that remote machine.

One caveat applies on Windows with a Claude account: Desktop can use its built-in SSH client there, and `ProxyJump`, Kerberos and certificates need a connection through Microsoft's OpenSSH client.